**When one worker returns nothing**

A blank answer from a single worker LLM does not halt the Claude Cookbook's orchestrator-workers example. The results still contain an entry for that subtask, but its text reads `[Error: Worker '<type>' failed to generate content]`, with the subtask type filled in, and a warning is printed to the console.

```python
if not worker_content or not worker_content.strip():
    print(f"⚠️ Warning: Worker '{task_info['type']}' returned no content")
    worker_content = f"[Error: Worker '{task_info['type']}' failed to generate content]"
```

This check is the response validation built into the Python class `FlexibleOrchestrator`.